Messages API rate limits on the Claude API come in three measures for each model class: requests per minute (RPM), input tokens per minute (ITPM), and output tokens per minute (OTPM). Going over any one of the three returns a 429 error that describes which rate limit was exceeded. If the response includes a `retry-after` header, the client should wait that number of seconds before sending the request again.